**Worked example: a Friday recap with Gmail down**

Suppose an owner uses Anthropic's small-business plugin with QuickBooks, HubSpot, Google Calendar, Gmail and Slack connected, and asks Claude for a Friday recap. That request triggers the business-pulse skill, which writes a one-page business snapshot. Had the owner wanted a start-of-week briefing, the request would have routed to /monday-brief, where business-pulse runs as the first link.

Following the skill, Claude queries each tool. HubSpot is read for pipeline by stage, deals moved or closed, deals gone cold and new leads. Google Calendar is read for key meetings, deadlines and events this week and in the next 7 days. Slack is read for urgent internal signals, and Gmail for urgent threads, customer complaints and time-sensitive requests.

In this example the Gmail call errors, a case the skill anticipates because it regards Gmail authentication as intermittently flaky. The prescribed handling is to drop the Watch List section silently, show no error mid-pulse, and note "Gmail unavailable" in the appendix.

Step 2 then turns the remaining data into three metrics. Accounts receivable (AR) aging sorts the open QuickBooks invoices by days since due date into 0–30, 31–60 and 61+, so an invoice 47 days past due lands in 31–60. Pipeline coverage divides the HubSpot weighted pipeline by the monthly revenue target. Revenue trend sets this month's QuickBooks revenue against the prior month; the alternative basis is 7 days of PayPal or Square against the prior 7 days.

Each section receives a green, yellow or red status from the cutoffs in `reference/thresholds.md`. Any metric whose tool returned nothing is marked "n/a" and noted in the appendix.